**Giving Team or Enterprise members skills from connectors**

Before letting members use connector skills in Claude Code, an organization should trust their Model Context Protocol (MCP) servers, because a skill's code or instructions can lead Claude into unintended actions, with prompt injection as one route. For Team or Enterprise members signed in through `/login`, **Plugins and skills** has to be on. Enterprise organizations using custom roles grant a per-role permission under **Organization settings > Roles** to every role that needs these skills. Both that permission and the switch an Owner enables under **Organization settings > Connectors** are named **Skills over MCP**.